The eli5 plugin is a community plugin in the GitHub repository anthropics/claude-plugins-community. Its README describes its job in one line: "Explain any topic like I'm 5." Given a topic, eli5 produces an HTML artifact made of big pictures and very few words, written for someone who knows nothing about the subject. The repository that holds it is deprecated and will be archived and then deleted. Plugins installed from that marketplace may stop loading, and the repository's notice says to install them again from claude.ai/plugins.